**Q: I assumed the claude.ai history import is all or nothing for the whole company. We'd like to start with one department in Claude Desktop on 3P. Are we stuck?**

It isn't all or nothing. In Claude Desktop on 3P (Claude Desktop on a third-party cloud provider), admins can turn on Claude.ai data import for one group at a time by using permission policies in the Enterprise Admin Console.

Pay attention to users who belong to several groups. For them, only the highest-ranked policy that sets Claude.ai data import applies. If someone is in both your first department's group and a broader group whose policies both set it, the ranking of those policies decides what that person gets.